**Choosing a failure response by timing**

How an MCP server should report a problem to a self-hosted Claude Managed Agents deployment depends on whether the tool is already under way. If it isn't, a request lacking the needed scope gets `403`, and one whose token is absent or invalid gets `401`. If it is, those responses could lead the deployment to resend the request, executing the tool a second time. Every failure from that point on is therefore reported as a tool error.